**Corrections log: an internal wiki entry on Claude Managed Agents**

Four statements in our team's wiki entry on Claude Managed Agents (beta) were inaccurate. Each appears below with its replacement.

**Old text:** "A session's transcript disappears when the agent finishes its task."
**Replacement:** A session is a stateful resource. Its transcript stays in place until you delete it, so removal is an action that we have to take ourselves.

**Old text:** "Managed Agents can never be used with zero data retention."
**Replacement:** Managed Agents, including the agent toolset (the built-in tools such as `bash`, `grep` and `web_fetch`), is not eligible for zero data retention (ZDR). One case is excepted, namely self-hosted Managed Agents under Legacy ZDR. The word "never" hid that case.

**Old text:** "HIPAA eligibility varies by sub-feature, so check each one."
**Replacement:** There is nothing to check feature by feature. Claude Managed Agents is not eligible for HIPAA, and this holds for all of its sub-features, the agent toolset among them. The self-hosted exception belongs to the ZDR status, and it should not be copied into the HIPAA line.

**Old text:** "These terms concern only the sessions endpoint."
**Replacement:** The ZDR and HIPAA statuses apply to three endpoints:

* `/v1/agents`
* `/v1/sessions`
* `/v1/environments`

The earlier author probably focused on `/v1/sessions` because transcripts belong to sessions. Calls to `/v1/agents` and `/v1/environments` fall under the same data-handling status, so the wiki's endpoint inventory now lists all three.